To stop personal mods (plugins whose behaviour lives in a hooks module) from loading in Claude Code while organization-deployed and built-in ones still load, an administrator has one switch. It blocks modules a person installed, passed with `--plugin-dir` or placed in their mods folder, at load or reload, so a module already running when it is set keeps going until its next load or reload. Status lines, settings hooks and `/goal` are unaffected, and `claude plugin test` falls outside it because those tests use a separate engine and put nothing into a session. That switch is `sec-default`'s `allowManagedModsOnly`.